**Q: I've got a supplier's bid in hand, but purchasing hasn't decided anything yet. How will `quote-build` in claude-for-manufacturing describe it?**

It cites the bid as "a supplier quote, not awarded", together with its date, and it does not label the line sourced. That is the rule in the plugin's supplier-bid contract for any bid with no selection record. A selection record is the entry the `supplier-quote-request` skill writes when the buyer states which bid they chose; the buyer decides and the skill only records it. A recommendation from the skill never counts as a selection record, so even a recommended bid is cited as not awarded until the buyer has stated a decision.